Claude for Outlook, Anthropic's add-in announced in public beta for all paid plans, passes the context of an email along to that email's attachments. When a user opens an attachment in Word or Excel, Claude already knows what the sender asked for. This fits the wider design of Claude for Microsoft 365, in which one conversation keeps its full context across Excel, PowerPoint, Word and Outlook.